Architecture, system design and strategic decisions about what to build are where Anthropic expects engineers to concentrate, as AI takes over most of the tactical labor of writing, debugging and maintaining code. This division of work is a forecast, not a measured result. Anthropic lists it under the label "Evolution of abstraction" among the predictions in its 2026 Agentic Coding Trends Report.